**No need to remove values one by one**

A theater-ticketing company's alert bot filters events by six categories, and the request is refused. The developer begins deleting one category per attempt to find the bad one.

The response already holds the answer. When the Claude Compliance API rejects a value in an array parameter, the 400 `invalid_request_error` message gives the parameter name, then the element's position, then the constraint that failed:

```text
activity_types[].0: Input is not one of the permitted values.
```

Here `.0` singles out the element at position 0 of `activity_types[]`, and the text says it is not a supported activity type. He can log the submitted values with their positions, find the one named, correct it against the supported values listed for the Query compliance activities operation, and resend. Retrying without a change gives the same 400.